**Finding the conversation behind a pull request**

A backend developer is assigned to review a pull request that no teammate wrote by hand. She has been messaging people one at a time to ask where it came from and why.

Claude Tag's attribution answers that faster. When Claude acts as itself on code, its commits and pull requests show the Claude GitHub App as the author, and each one links back to the Slack thread it came from. She follows the link from the pull request to that thread.

In Slack, Claude posts as the Claude app, and its work happens in threads that anyone in the channel can read, so as a channel member she can see the discussion for herself. This attribution covers actions Claude takes as itself. A task that uses a member's personal connectors is recorded under that member's name instead.